**Q: Past review bots I've used only looked at the changed lines and buried me in nitpicks. How does Claude's Code Review work, and what shows up on the PR?**

Code Review, Anthropic's hosted pull request review service for Team and Enterprise plans, uses a set of review agents that analyze the diff against your full codebase, not just the changed lines in isolation. It deduplicates and ranks the findings, so you read a handful of real issues instead of a wall of nitpicks.

Each finding arrives as an inline comment from Claude on the specific line, tagged by severity, with an explanation and a suggested fix. A summary table of the findings appears in the check run.